**Does default-workspace usage need special handling in Claude Console analytics?**

It does not. The beta Usage and Cost Analytics API treats a Claude Console organization's default workspace like any other. Its usage and cost rows carry the workspace's own `wrkspc_` ID in `workspace_id`, and putting that ID in `workspace_ids[]` narrows a report to it. The only extra step is learning which ID it is. Take a candidate from the rows and look it up; a response with `"name": "Default"` confirms it. The endpoint for that lookup is Get Workspace.